# Omitted, null and disabled: three different values for `workflows`

In Claude Managed Agents (beta, header `managed-agents-2026-04-01`), an agent's `multiagent` configuration can use the `multiagent_20261001` type. This type starts from a permissive position, with three things enabled by default:

- `workflows`, the dynamic workflows feature, which lets the agent start a workflow run for work with many pieces, such as hundreds of documents.
- `subagents`, which covers delegation to other agents.
- `subagents.inline_agents`, which lets the agent delegate to agents that it defines itself.

The `workflows` setting deserves close study, because the same input has different results depending on the request that carries it.

| Request | `workflows` left out | `workflows: null` |
|---|---|---|
| Create an agent with this type | Enabled | Enabled |
| Switch an existing agent to this type | Enabled | Enabled |
| Later update to an agent whose workflows are disabled | Stays off | Enabled |

On creation and on a type switch, an absent field and a `null` field both produce the default, which is on. On a later update they part ways: an absent field keeps disabled workflows disabled, while `null` enables them. Neither form ever means "off".

Turning the feature off takes an explicit value:

```json
"workflows": {"type": "disabled"}
```

Use it when the person the agent is built for has said not to use workflows, or has asked to keep the agent's cost down. Once it is set, later updates can leave `workflows` out and the feature remains off.

Even when workflows are wanted and the default would supply them, write the `workflows` setting out in the agent's configuration. A reader of that configuration can then see that the feature is on without having to remember the table above.